**Setting the workspace once for a whole shell session**

With a Claude API key scoped to the organization, a run of `ant` CLI commands may all need the same `wrkspc_...` ID in the `anthropic-workspace-id` header. Exporting `ANTHROPIC_WORKSPACE_ID` supplies it, and the global `--workspace-id` flag is the equivalent on a single command line.

```bash
export ANTHROPIC_WORKSPACE_ID=wrkspc_...
ant models list
```

One caution applies: on an Admin API command, `--workspace-id` is that command's own flag and identifies the workspace being managed.